# Case study: a refusal in the middle of a server-tool loop (Claude API, beta)

The Claude API's `tools` parameter covers two kinds of tools. With client tools, the model returns `tool_use` content blocks, the developer runs the tool on the generated input, and results can optionally go back in `tool_result` blocks. Server tools, such as the web search tool, each have their own behavior. A companion parameter, `tool_choice`, tells the model to use a specific tool, use any available tool, decide by itself, or use no tools.

Consider a request that uses web search and is refused partway through its server-tool loop, after producing partial content that is continuable. The refusal's `stop_details` contain a `fallback_credit_token`. The beta Message Batch endpoint (`POST /v1/messages/batches`) accepts that token in `params`, where it gets the retry's cache-creation tokens for the previously warm prefix billed at the cache-read rate.

The developer first resends the exact body with the token on an eligible fallback model, from the same organization, workspace and platform, within 5 minutes. The API answers with a 400 saying that the token must be redeemed by continuing the partial response. A token minted under these circumstances may only be redeemed with the appended-assistant form.

The corrected retry keeps the original body and appends one `assistant` message. That message contains the partial text, with trailing whitespace stripped from the final text block, and the paired server-tool blocks streamed before the refusal. Ending on an `assistant` message is a prefill, and on a model that otherwise disallows assistant-turn prefill the token authorizes this one.

Had the request forced `tool_choice` or set `output_format`, the appended-assistant form would not have been available.